A container port operator runs all AWS changes through a home-grown deployment service. Its developer needs the exact settings and identifiers for a bucket that Anthropic will write to, and has started guessing them.

Guessing isn't needed. For customer-owned storage in Enterprise Frontier Safeguards (EFS, in beta), which keeps Sealed Safety Data in your own Amazon S3 bucket, the Claude Console supplies them at the **Create in AWS** step of the **Connect storage** dialog:

1. Select **CloudFormation** to download the template, even though you won't deploy it.
2. Select **Your own tooling** and note the external ID and the role ARNs.

Copy every setting from the template, because **Test setup** checks parts of your setup against it. Replace the `${…}` placeholders with your own values, and use `aws` for the partition.